For Claude to read a user's evaluations in Find Your Great, together with scores measured against that user's level, the reasoning behind them and the dated evidence under each score, the user grants one particular scope (a category of data) when connecting. That scope also contains written summaries by day, week and month. In the Find Your Great connector on the Claude marketplace, its name is Career Signals.